**Counting Microsoft 365 writes in Claude Desktop audit logs**

The way to count writes made through the local Microsoft 365 connector is by tool name. Take the `m365_tool` value from each `builtin_m365_call` event, check whether it is one of the connector's read and search tools, and treat every tool outside that set as a write. The event also has a flag that looks suited to the job but is not proof. Claude Desktop on 3P sets `is_write` to `true` whenever it has not confirmed that a tool is read-only, and to `false` only when it has.